**Check the destination before adding server-side refusal recovery**

Where a Claude request is sent decides whether the API can rescue it after a refusal. Traffic through Amazon Bedrock, Vertex AI or Microsoft Foundry has no server-side rescue available. For Claude Platform on AWS, the docs do not list the option. Requests submitted through the Batches API are stricter still: including the option gets it rejected. The option in question is the beta `fallbacks` parameter, written in its array form as `fallbacks=[{"model": "claude-opus-4-8"}]`.